A document-summarizing platform has decided to leave traffic with protected health information (PHI) in its present Claude Platform organization and run everything else elsewhere. The admin doesn't know where the additional organization comes from.

For Enterprise Frontier Safeguards (EFS), this second organization carries only traffic without PHI, is set to **Customer use**, and is separate from the company's internal organization. There are two ways to obtain it. When the Verification Portal offers an organization for customer use, the admin creates or links the second organization there. When it doesn't, the admin asks the company's Anthropic account team.

Accepting the terms comes next. After that, the admin sets up EFS and onboards customers inside the second organization. The current organization keeps the PHI traffic and doesn't get EFS.